**Q: We rolled out the Claude Office add-in, and now one colleague can't find it at all while another can't get it to connect. Is there a troubleshooting tool, or are we on our own?**

The Claude for Microsoft 365 Install plugin includes a command for this, `/debug`, which diagnoses deployment issues. Its listing in the Claude marketplace names three kinds of problem: stale config, connect failures, and a missing add-in. Both of your cases appear there, since the first colleague has a missing add-in and the second has a connect failure. The same plugin is the one that provisions direct cloud access for the add-in.